Marcus leads a release team and is packaging its routines for Claude. Two needs keep coming up. People want to trigger the "prepare release notes" routine by name, and they want Claude to be able to hand the license review to something focused on only that job.

A Claude plugin, the package people add once to bring a workflow into Claude, has a piece for each need. Commands are named actions, which suits the release notes routine. Agents are specialists that Claude can delegate to, which suits the license review.

Marcus can include a command, an agent, or both, with or without skills and an MCP connector, because a plugin combines its pieces freely. Chat, Cowork, and Claude Code each load different parts of a plugin, so he should confirm support on the surfaces his team uses.